**Q: Need the exact model ID strings for the high-capability Claude models. Dots or dashes in the version?**

Dashes. Three Claude models suit a capability-first approach, meaning that you start with a highly capable model and optimize for efficiency afterward:

| Model | Model ID |
| --- | --- |
| Claude Opus 5.6 | `claude-opus-5-6` |
| Claude Fable 5.2 | `claude-fable-5-2` |
| Claude Mythos 5.2 | `claude-mythos-5-2` |

Knowing the third ID does not grant access to it. Claude Mythos 5.2 is available only to organizations verified through Anthropic's verification programs, such as the Cyber Verification Program. One behavior is shared by all three: adaptive thinking is always on in Claude Opus 5.6, Claude Fable 5.2, and Claude Mythos 5.2.